`MyBrowser` is Anthropic's example driver for the beta browser toolset in the Python and TypeScript SDKs. It subclasses `BetaAbstractBrowserToolset20260801` and implements three members: `navigate`, `screenshot` and `left_click`. It also defines `_browser_state` (`browserState` in TypeScript), the state report that no driver can omit. The example runs under the tool runner with early start, which lets a call begin while Claude's response is still streaming. A call that has started can't be taken back.

```python
class MyBrowser(BetaAbstractBrowserToolset20260801):
    def _browser_state(self, context: BetaToolsetCallContext) -> BetaBrowserState: ...

    def navigate(
        self, context: BetaToolsetCallContext, input: BetaBrowserNavigateInput
    ) -> BetaBrowserNavigateResult: ...
```